Editing an agent's prompts and skills round after round carries a risk: the agent may come to fit its eval cases instead of the job it was built for. Anthropic's forward deployed engineers recommend a check ahead of every release, run on cases that were kept out of the improvement loop they call hillclimbing. Their agent-building playbook of December 7, 2026 refers to those reserved cases as a held-out set.